A coding agent on the Claude Messages API launches its 4-minute test suite through the bash tool, and you want Claude to keep working in the meantime. That call can't take a `status: "running"` first result, because bash is an Anthropic-schema client tool. The text editor, memory and computer use tools share the restriction. Define a custom tool such as `run_tests` for the slow command instead, which makes its calls eligible for async tools.